**Self-hosted worker cloud credentials and async tools**

A self-hosted worker's AWS or Google Cloud credentials must stay out of reach of tool calls in Claude Managed Agents (beta, header `managed-agents-2026-04-01`). With async tools, the agent calls tools from scripts, and a script whose calls can use those worker credentials can confirm its own call. The safeguard is placement: run tool calls where they can reach neither the credentials nor the cloud metadata server.